Anthropic's signature doesn't extend to a `tunnel-gateway` or `tunnel-client` image that you build to add a forward proxy's certificate authority (CA) for a Claude Enterprise MCP tunnel. The cosign check covers only the published images that your builds start from, so verify those and keep their digests. Upkeep falls to you as well: you're responsible for keeping every image that you build current.